**Each first-wave result gets a skeptic**

A subagent might report that a function has a bug at a certain line. In Anthropic's orchestration mode example for the Claude API, that result does not reach the main agent unchallenged. After all first-wave work is done, another subagent of the same kind is assigned to disprove it by working the claims out again from the files themselves, with instructions to choose refuted if doubt remains. The report and the verdict are both delivered to the orchestrator. Splitting the work and then challenging the output in this order is the fan-out-then-verify pattern.